**I finally got Claude Cowork to produce a design drift report I'd post on a PR. How do I get that same review again with our own rules?**

Tell Claude to save what you've done as a skill of your own:

```
Make what we've done in this task so far into a skill called /drift-review.
```

Layer in your team's standards: severity thresholds, allowed exceptions, the component-to-code mapping and the comment tone that your engineers respond to. This takes a few minutes of conversation, and the skill runs with those standards from then on. Review the resulting `/drift-review` skill, and save it yourself if Claude hasn't already done so.